**Q: How do I stop my client from executing the same tool call twice in a Claude Managed Agents session with async tools? I saw one call listed in two idle events.**

That repetition is normal: several idle events can list the same call, including one you have already started. Deduplicating is your client's job, and it takes two writes per call. Record the call's event ID before you start the tool, and record the tool's result before you send it.

Keep both in storage that outlives your client process. An in-memory set disappears on restart, and the restarted client could then run a call again. With a durable record, it can check whether a call was already started and whether a result already exists.